**Which Claude models work with Resumable Messages?**

*Need the exact model IDs. Is `claude-opus-4-8` too old?*

`claude-opus-4-8` is supported. Resumable Messages, a beta feature (header `resumption-2026-10-08`) that lets a paused response be resumed, lists fourteen models:

- **Fable:** `claude-fable-5-2`, `claude-fable-5-1`, `claude-fable-5`
- **Mythos:** `claude-mythos-5-2`, `claude-mythos-5-1`, `claude-mythos-5`
- **Opus:** `claude-opus-5-6`, `claude-opus-5-5`, `claude-opus-5`, `claude-opus-4-8`
- **Sonnet:** `claude-sonnet-5-6`, `claude-sonnet-5-5`, `claude-sonnet-5`
- **Haiku:** `claude-haiku-5-5`

Note that `claude-opus-4-8` is the only version 4 model on the list, and `claude-haiku-5-5` is the only Haiku model, so compare your model ID against these strings before enabling the feature.